Claude Platform on AWS organizations have two ways to enable the Compliance API. A user with the Admin role can open the Claude Console and turn on the **Compliance API** toggle on the Compliance page. Alternatively, Update Compliance Settings can be called with AWS credentials. In both cases, the IAM principal must have the `UpdateComplianceSettings` action on `Resource: "*"`.